Retention of tool output has a boundary in Claude Managed Agents self-hosted sandboxes. Tools such as bash and file operations run in your container, and once their output reaches your infrastructure, Anthropic cannot enforce how long it is kept. Log retention and redaction on your side are yours to set. Tool inputs and outputs still flow to Anthropic's control plane so the model can see results, but any copy that your worker or container writes to your own logs is governed by the rules you apply.